In an example scheme for routing support tickets with Claude, a password reset or billing inquiry falls under account management, a software bug under technical issue, and a question about shipping under order-related. Critical system failures belong to emergency support, while API usage questions belong to integration and API. The remaining groups are product information, user guidance, feedback, service request, security concerns, compliance and legal, and training and education. These twelve groups, each split into subcategories, are example user intent categories.